**Should I budget zero for Claude after rolling out Linked billing, or will some spend remain ours?**

Expect some to remain if you serve traffic that Linked billing can't charge. This beta Claude Platform OAuth feature has two gaps. Certain customer organizations can't be billed this way, including those billed through a cloud marketplace (AWS, Google Cloud, or Azure) and those with only a Claude subscription and no Claude API access of their own. Certain endpoints can't bill a customer either, namely Message Batches and Claude Managed Agents. In both cases you serve the request by sending it as one you pay for, with `bill_to` set to `self` or with no `billing_policy` in the body. An organization that Anthropic has limited to billing customers can't pay for requests itself.